Deep Scan is the Claude Security feature that produces a deep baseline scan of your code. You start by creating a project and connecting up to eight repositories, which can come from GitHub or from other Git providers. Claude then reads the code, writes a threat model for the project, and runs the baseline scan. Claude Security is in beta for users on Enterprise plans.